**Is one field enough to flag refusals in Managed Agents? I'd like to check only `stop_details`.**

Keeping my event handler minimal.

**Answer:** One field will miss cases. In Claude Managed Agents, where streaming refusals are in beta on the Claude API and Claude Platform on AWS, a refusal ends the turn and the session goes idle, which you see as a `session.status_idle` event in the session's stream. Treat the turn as refused when either `stop_reason.type` or `stop_details.type` on that event equals `"refusal"`. Each field has a gap: `stop_details` can be `null` even on a refused turn, and `stop_reason.type` can read `"end_turn"` on one. Guard against `null` when you read `stop_details`, because that is also its value on every turn that wasn't refused.